**First project with Claude's memory tool. Should I design a big folder hierarchy up front, and can all my projects share it?**

Start smaller than that, and keep projects apart. The Claude Cookbook memory tutorial (for Claude Sonnet 4.6, dated May 22, 2025) advised beginning with a single memory file for patterns, such as `/memories/patterns.md`. It also advised implementing per-project memory isolation to prevent cross-contamination, so that one project's stored notes do not mix with another's.

You implement that separation yourself, because the memory tool (`memory_20250818`) on the Claude API is client-side: Claude makes the tool calls, and your application executes them and controls the storage. The tutorial described memory as a beta feature.